On her company laptop, data engineer Priya tried to lift the file restrictions on sandboxed commands in Claude Code, but writes are still blocked. She had set `sandbox.filesystem.disabled` to `true` in `~/.claude/settings.json`.

That key has user or managed scope, and managed settings, the ones an organization deploys, can lock it. Claude Code ignores a `true` from user settings or `--settings` when managed settings do any of the following:

- set `sandbox.filesystem.disabled` to `false`
- set another `sandbox.filesystem` key
- list a `sandbox.credentials.files` entry with `"mode": "deny"`
- set `sandbox.credentials.preset` to `"standard"`

Priya can ask her administrator whether one of these is deployed. Valid `mask` entries, `envVars` entries, and `Read` or `Edit` deny rules don't lock the key, so they wouldn't explain her symptom. Even when unlocked, the key is for trusted workloads only, because commands can write anywhere she can.